Say a developer wants release 2.24.0 of the Claude API's command-line tool in particular. The plain install command names no version, so the number has to be added to it:

```bash
curl -fsSL https://platform.claude.com/install/ant.sh | sh -s 2.24.0
```

Version numbers to choose from appear at github.com/anthropics/anthropic-cli/releases, the GitHub releases page. The piece of the command that hands the chosen version to the `ant` CLI's install script is `sh -s`.